Moving a workload from the Claude API to Amazon Bedrock means changing the ID used to call Claude Fable 5. Amazon Bedrock expects `anthropic.claude-fable-5`, while Amazon Bedrock (bedrock-runtime) expects `global.anthropic.claude-fable-5`. No such change is needed on the other platforms. The unprefixed `claude-fable-5` that works on the Claude API also identifies the model on Claude Platform on AWS, on Microsoft Foundry, and on Claude Models on Google Cloud in both the Anthropic managed and Google managed offerings.